For the Claude API, Workload Identity Federation takes the place of `ant auth login` credentials in CI (continuous integration). The `ant` CLI lets a logged-in developer pass an access token to `curl` or another HTTP client through `ant auth print-credentials --access-token`, but that pattern is not the one to carry into a pipeline. When Claude API calls run as part of a CI job, Workload Identity Federation is how they should authenticate.